A teacher who recently moved from California to Texas asks Claude for three tiers of a geography lesson. He worries that the content will follow his old state's expectations.

The social studies reference of Anthropic's `k12-lesson-differentiation` skill addresses this directly, because social studies standards are state-specific. If a teacher names a state, or one was established earlier in the conversation, the skill tells Claude to anchor to it and use that state's standards framework as the primary content scope reference. Its examples are the California HSS Framework, Texas TEKS and New York Passport to Social Studies. For this teacher, saying "Texas" points the work to TEKS. If he names no state and none can be inferred, Claude is told to ask him.